A language-learning app points its agent at German and Spanish reading sites, a few of which have accented letters in their hostnames. The list worked in the developer's Messages API prototype, but creating the agent on Claude Managed Agents (beta, header `managed-agents-2026-04-01`) returns a 400 `invalid_request_error`.

The two products treat such names differently. The Messages API server tools accept Unicode entries in their domain filters, although the Messages API recommends against them. In Managed Agents, every domain in `allowed_domains` or `blocked_domains` on the `web_search` and `web_fetch` entries must be ASCII: letters, digits, hyphens, underscores, and dots make up the hostname.

The fix is to write each internationalized domain name in its Punycode form, the ASCII spelling that uses the `xn--` prefix. A format error message names the list and the zero-based position of the domain, as in `allowed_domains.0`, which shows which entry to convert.